**Q: Flag or env var for choosing an `ant` profile: any practical difference?**

From version 2.17.0 of Anthropic's `ant` CLI, yes. A profile is a named, saved set of settings and credentials, and the two ways of selecting it treat three variables differently: `ANTHROPIC_API_KEY`, `ANTHROPIC_AUTH_TOKEN` and `ANTHROPIC_BASE_URL`.

With the `--profile <name>` flag, the request ignores all three. With the `ANTHROPIC_PROFILE` variable, all three still win. The flag is the better choice when your shell may hold a leftover key or host override that shouldn't apply.

Two cautions go with the flag. `ant beta:worker` ignores `--profile`. Other requests fail if the named profile is missing or logged out, unless `--api-key-stdin` or `--auth-token-stdin` passes a credential.